**Q: How does the fraud-detection skill in anthropics/healthcare know which primary code an add-on code belongs with?**

A: It reads the `aoc` reference table, which holds pairs of add-on codes and their primary codes. That table feeds detector D3, one of the skill's deterministic claim checks. CMS releases the data quarterly as a zip file whose name ends in an effective date:

```
cms.gov/files/zip/add-code-edits-medicare-effective-MMDDYYYY.zip
```

Two details matter when fetching it. The filename carries that date suffix, and the contents are in fixed-width format, so they need preprocessing before they are loaded.